**Which permission mode depends on the model in use**

The choice of model matters when picking a permission mode for a Claude Agent SDK session. Classifier review of actions before they run is available only with certain models and certain providers, and a session running an unsupported model cannot use it. The mode carrying these requirements is `auto`, called auto mode. Before relying on it, an application should confirm that its model and provider are among those auto mode supports, including any model it plans to switch to partway through a session.